**Q: With a Claude shopping agent, customers end up checking out in some third-party assistant, don't they? And what does the seller side get out of it?**

They don't, according to Anthropic. Its Claude for commerce page says shoppers get help finding, comparing, and deciding inside the company's own app, and then check out without going to a marketplace or third-party assistant. Anthropic's point is that the company keeps its customer relationships. That describes the consumer agent, the customer-facing type.

For sellers, Anthropic points to the merchant agent, which is internal. It says one merchant agent covers ground that used to take a few operators, such as catching price drift, keeping the catalog current, or drafting promotions.